A marina operator lets dock staff ask Claude about berth reservations stored on an office server. The developer assumes that because Anthropic checks the office's certificate, Anthropic will also renew it.

On a Claude Enterprise MCP tunnel, which protects traffic between Anthropic and a proxy inside the organization's network, those two jobs have different owners. Anthropic validates the proxy's server certificate against the organization's certificate authority (CA) before it sends requests to the proxy. The private keys of the CA and the server certificate stay with the organization, so the marina must secure them with its own secrets-management controls. Replacing the server certificate and the CA in time is also the marina's task. The developer should store both keys under those controls and track the expiry dates of the certificate and the CA.